**Voice app. Text-to-speech reads "Here is..." before every answer. Fix on Claude 4.6?**

Tell Claude directly in the system prompt to skip the lead-in:

```text
Respond directly without preamble. Do not start with phrases like 'Here is...', 'Based on...', etc.
```

Another option is to have Claude write its answer inside XML tags, so your code can pick out the tagged part. Structured outputs and tool calling also work for this. Should an introductory phrase still slip through now and then, strip it in post-processing before the text reaches your speech engine. Don't reach for prefill, the older trick of writing the first words of the assistant's reply yourself: Claude 4.6 and later models and Claude Mythos Preview return a 400 error when the last assistant turn is prefilled.